**Q: Parallel Search plugin for Claude: full tool list?**

The Claude marketplace listing for Parallel Search names 12 tools:

- `web_search`
- `web_fetch`
- `web_research`
- `web_decisions`
- `find_verticals`
- `search_vertical`
- `image_search`
- `send_feedback`
- `web_monitor_create`
- `web_monitor_list`
- `web_monitor_events`
- `web_monitor_cancel`

You may not see all 12, because tool availability varies by account and client. Parallel account status matters too: Research, advanced image search and monitoring require sign-in, whereas Search, Fetch, Decisions and fast image search work without a Parallel account, subject to usage limits.